`SDKContextUsage`, the structured `/context` report in the TypeScript Agent SDK (exported since v0.3.232), is a leaner type than `SDKControlGetContextUsageResponse`. It contains only the data needed to render the context usage breakdown, such as token totals and per-category rows. Display fields such as `color` and `gridRows` are not part of `SDKContextUsage`, so code that handles it should not expect to find them.